**Our laptops can't reach GitHub or any internal file server. How do I still get our company plugins into Claude Desktop on 3P?**

Use the organization plugins directory, `org-plugins/`. It is a system-wide folder on each device, and Claude Desktop on 3P loads organization plugins from it. You copy the plugins onto the machine, and the app reads them from that folder.

The directory exists for your situation: devices that can't reach a git server or an HTTPS file host. For most deployments, a plugin marketplace is the recommended way to distribute plugins instead, so if some of your devices can reach one of those hosts, a marketplace is the better fit for them.